A project that calls Claude Opus 5.6 in both `global` and `us` on Claude Models on Google Cloud (Google managed) finishes enabling data sharing with two requests, one per location. Each targets `claude-opus-5-6` and sets `publisherModelConfig.dataSharingEnabledProvider` to `ANTHROPIC`, after which Anthropic has access to the model's prompts and responses. Each also needs `updateMask` set to `dataSharingEnabledProvider`, or else other settings for the model, logging included, are replaced. These requests come after the addendum consent and model enablement steps, and the request to send is `setPublisherModelConfig`.